**Accepted at creation, invalid at first use**

A successful create or update request shows only that a web tool setting was valid at that moment. Claude Managed Agents, currently in beta, looks at the configuration once more, when the session first initializes `web_search` or `web_fetch`. If a setting such as `allowed_domains` or `user_location` has stopped being valid by then, waiting will not help, because the session makes no retry and goes back to `idle`. The signal for an application to watch is the `session.error` event.